Two pieces of setup let a tool-heavy task carry on automatically after its history would exceed the context window. Both apply to the tool runner, the beta Claude SDK helper that manages the tool loop and sends the API's summary back on subsequent requests. First, create the runner with the `compact-2026-01-12` beta yourself, because it isn't attached for you. Second, place an entry in the `edits` array of `context_management`, with the type `compact_20260112`.